Lucía is building a small Rust admin panel for an online bookshop that submits its Claude requests in bulk. Staff need buttons to start a bulk job, check on it, call it off, see all jobs and clear one away.

In the Anthropic Rust SDK these jobs are message batches, and the beta resource `client.beta().messages().batches()` covers every button. Three methods return a `BetaMessageBatch` when awaited: `create(BatchCreateParams)` sends `POST /v1/messages/batches`, `retrieve(BatchRetrieveParams)` sends `GET /v1/messages/batches/{message_batch_id}`, and `cancel(BatchCancelParams)` sends `POST /v1/messages/batches/{message_batch_id}/cancel`. The overview screen uses `list(BatchListParams)`, which sends `GET /v1/messages/batches` and returns `Page<BetaMessageBatch>`. The clear button uses `delete(BatchDeleteParams)`, which sends `DELETE /v1/messages/batches/{message_batch_id}`. It returns a different type, `BetaDeletedMessageBatch`, so Lucía handles that result separately.